The launch-your-agent skill from Anthropic has a pattern for agents that a founder's customers use inside the founder's product. The founder's app calls the Claude Managed Agents API, creating a session per user (or per job). Each end user has a vault for credentials, identified with `metadata.external_user_id`, and webhooks signal completion. The app's own UI streams events, shows outputs and surfaces the confirmations raised by the `always_ask` permission policy.